**`{**message, "content": [...]}` for cleaning an assistant turn (Python)**

The expression `{**message, "content": [...]}` copies an assistant message with a filtered content list. With the Anthropic Python SDK, it prepares a turn for reinsertion after a `compaction` block, the summary produced by the Claude API's beta threshold compaction. Text and tool blocks pass through untouched, while `thinking` and `redacted_thinking` blocks are left out. A second comprehension then discards any assistant turn whose content became empty.

```python
cleaned = {
    **message,
    "content": [
        block
        for block in message["content"]
        if block.type not in ("thinking", "redacted_thinking")
    ],
}

preserved_messages = [
    message for message in preserved_messages if message["content"]
]
```